**Q: I'm triaging for an MCP SDK. A bug report is clear and complete, and anyone could begin fixing it today. Which status label fits?**

`ready for work` fits. In Model Context Protocol (MCP) SDK repositories, that status label marks an issue that has enough information for someone to start on it. Use the name exactly as written, since every MCP SDK repository must spell its status labels identically.

Status is a pick-one category, so `ready for work` is chosen in place of the other four labels: `needs confirmation`, `needs repro`, `good first issue` and `help wanted`. Priority is a separate label. It is applied only to actionable issues, and it ranges from `P0` for critical problems down to `P3` for nice-to-haves and rare edge cases.